**Two things from an experienced agent author: can my Claude Code agent start working without me typing the first message, and is `TaskOutput` still the recommended way to get a background task's results?**

On the first point, yes. Since Claude Code 2.1.83, an agent can declare `initialPrompt` in its frontmatter, and that auto-submits a first turn, so you don't have to send the opening message yourself.

On the second point, no. The same release deprecated the `TaskOutput` tool. The replacement is the `Read` tool, pointed at the background task's output file path. If your agent instructions still mention `TaskOutput`, change them to use `Read` on that path.